**Briefing for Secondary Writing Teachers: What `k12-lesson-differentiation` Does for Below-Level Writers**

Anthropic's `k12-lesson-differentiation` skill, included with Claude for Teachers, adapts a lesson into below-, at- and above-level versions. Its English language arts (ELA) reference sets these expectations for writing lessons.

**Supports by writing type.** Argumentative or opinion writing is paired with a claim–reason–evidence frame. Narrative writing receives a story spine or a structured story map. Informational or explanatory writing starts from a web organizer that leads to a paragraph frame.

**Sentence help.** The reference separates two kinds of openers. "The author argues that slavery was wrong because…" answers the task for the student and is rejected. "The author argues that ______ because ______" and "My claim is ______. One reason is ______." structure the student's own thinking without completing it and are accepted.

**What counts as a failure.** When the standard requires the original form, reducing the writing purpose is a listed error, whether an argument becomes a summary or a multi-paragraph piece becomes a single sentence. Besides task-answering starters, the other listed errors are substituting an easier text, passage or prompt, handing out pre-filled organizers with only a blank for the final answer, and telling students what a text is about before they read it.

**A warning that usually will not appear.** The skill has a foundational literacy flag, a teacher-plan note for cases where decoding or fluency seems to be the primary barrier. Plans for grades 6–12 omit it unless there is a specific signal of a late-identified reading disability. The reference attributes below-level comprehension difficulty at those grades more often to vocabulary gaps, thin background knowledge or weak inference skills.